Nobody on the team remembers writing code that alters old messages, yet a video-game QA agent on Claude Fable 5.1 has grown through many contributors, and the lead wants evidence either way.

The Claude API can help supply it. Thinking blocks pass the API's prefix check only while everything before them (system prompt, tool list, earlier messages) is unchanged, so an edit to an earlier turn makes later blocks fail.

The test has three parts. The team adds the beta header `thinking-binding-controls-2026-08-01`, which the setting requires. They set `prefix_mismatch_behavior`, found under `thinking.block_binding`, to `"drop_block"`, so the API drops invalid blocks where `"error"` would reject the request with a 400. Then they run an ordinary testing session and log `input_transformations`. That log helps them find edits that their harness, the code that assembles each request, makes to the history.